**If I swap sandbox runtimes, do I have to redesign how scripts reach my MCP servers? And doesn't the sandbox need network access to call them?**

No on both counts. In MCP programmatic tool calling, where the model writes code that calls tools from a sandbox, the integration pattern stays the same for every runtime:

1. The host injects function stubs into the sandbox.
2. The host intercepts calls to those stubs over an in-process or stdio channel.
3. The host dispatches each one to an MCP server as a `tools/call` request.

Because the channel between sandbox and host is in-process or stdio, the sandbox's network permissions can remain fully denied.